Inspectors using a construction punch-list app walk a floor, then send Claude their notes, roughly every quarter of an hour. Each request repeats a long building specification, and the developer runs a timer that fires dummy requests just to keep that text warm.

Claude prompt caching, which lets the API resume from a stored prompt prefix, has a longer lifetime for this pattern. Entries last 5 minutes by default. Adding a `ttl` key to the `cache_control` object extends that to one hour:

```json
"cache_control": {
  "type": "ephemeral",
  "ttl": "1h"
}
```

The 1-hour duration comes at additional cost and is offered on every platform that supports prompt caching. It suits prompts reused less often than every 5 minutes but more often than hourly. A prompt sent more frequently should stay on the 5-minute cache, which refreshes at no extra charge.